**Q: Do I have to change my system clock settings to get Claude Code to show 24-hour times in another time zone?**

No, Claude Code has its own settings for the times it displays. `timeFormat` controls the format: times in the interface can appear on a 12-hour clock, on a 24-hour clock, in UTC, or according to a strftime pattern that you supply. `timeZone` controls the zone, showing interface times in a time zone other than your system's.

Both keys work in any settings file, so you can add them to `~/.claude/settings.json` as user settings, to `.claude/settings.json` or `.claude/settings.local.json` in a project, or have them deployed through your organization's managed settings.